**Q: What syntax do Claude Tag's auto mode allow rules use? Regex, JSON, some pattern language?**

None of those. An auto mode allow rule, which pre-approves an action so Claude's permission checker doesn't stop it, is one plain sentence describing work you approve in the scope. For example:

"Deploying to our staging cluster from a session in this channel is a normal, approved workflow."

Wording matters because Claude runs allowed actions with no approval in the moment. Name the tool, the action, and the environment the rule allows. When a rule unlocks a sensitive system, put it on the narrowest scope that needs it, such as a single Slack channel instead of a workspace or the whole organization.